**Reference entry: which Anthropic page settles a Claude API cost question**

Cost work on the Claude API draws on several pieces of Anthropic guidance, and they do not carry equal weight on every question. The claude-api skill's cost guide, which drives `/claude-api cost-optimize`, defers to other pages in two specific areas.

**Measured figures.** The Pricing page and the Cost Optimization page hold the per-model numbers. Those numbers change whenever a model is released, which is why the skill's guide restates few of them. Fetching both pages is a required step before a saving is sized. If the guide quotes a measurement and a fetched page shows a different one, the page is correct for planning purposes.

**Edits to conversation history.** Pruning old content on the client side reduces input tokens, and both Anthropic's cost guide and its cookbook show recipes for doing so. Those recipes were not written with preserved thinking in view. The Preserved thinking page governs which history edits are valid, so a recipe's appearance in the cookbook does not establish that the edit is allowed.

**Size of a saving.** No page settles this for a given project. The expectations attached to each cost lever come from Anthropic's published runs, and they convey direction and approximate magnitude. A developer should read them as a guide to which levers deserve attention and should avoid presenting them as promised results.

As an example, consider a developer who plans to drop old turns from an agent's history and wants to estimate the gain. The Preserved thinking page answers whether the edit is valid, the Pricing and Cost Optimization pages supply current figures, and the resulting estimate remains directional.